`InitSDK` is the call that initializes the Zoom Meeting SDK for Linux in the C++ code of "Transcription Bot (Linux)", a guide in the partner-built Zoom plugin for Claude. It takes an `InitParam` that sets the web domain, turns on logging by default, and selects heap memory mode for raw audio data. Any result other than `SDKERR_SUCCESS` is logged as a failure.

```cpp
#include "zoom_sdk.h"
#include <glib.h>

USING_ZOOM_SDK_NAMESPACE

InitParam init_params;
init_params.strWebDomain = "https://zoom.us";
init_params.enableLogByDefault = true;
init_params.rawdataOpts.audioRawDataMemoryMode = ZoomSDKRawDataMemoryModeHeap;

SDKError err = InitSDK(init_params);
if (err != SDKERR_SUCCESS) {
    std::cerr << "InitSDK failed: " << err << std::endl;
    return 1;
}
```